The v1 default of **Token issuer**, a selector in the Claude Console's Microsoft Entra wizard for Workload Identity Federation, serves tenants whose existing app registrations emit v1.0 tokens. It is the wrong choice when the app registration representing the Claude API audience issues v2.0 tokens, as it does with `requestedAccessTokenVersion: 2`. In that case, switch the selector to **v2.0 (login.microsoftonline.com)**. The matching issuer URL is `https://login.microsoftonline.com/<TENANT_ID>/v2.0`.